A planner is preparing to rebalance a couple's taxable account, and the husband also has a workplace retirement plan that the firm's systems don't see. Those outside investments could matter to the overall mix and to the timing of loss sales.

The portfolio-rebalance-review skill in Anthropic's Claude for Financial Advisors plugin calls these held-away accounts, meaning accounts held away from the system the review pulls from. Its examples are a spouse's 401k and assets at another custodian. The skill has Claude ask the advisor whether the household has any such accounts relevant to wash-sale coordination or the overall allocation picture. If the answer is yes, Claude requests those holdings manually, because there is no connector for outside accounts. In this case the planner would supply the husband's plan holdings herself.